The Braze connector for Claude has only limited write support. According to its marketplace listing, writes cover three things: content blocks, email templates, and media library asset uploads. Three listed tools match those areas:

```
create_content_block
create_email_template
create_media_library_asset
```

The other tools shown on the listing have names that begin with `get_`, such as `get_campaign_list`.